Having legacy zero data retention (Legacy ZDR) enabled on your Azure subscription is not enough to assume that every model on Claude in Microsoft Foundry runs without retention. Some models require data to be retained for 30 days, and the only exception is for customers who qualify to use them with zero data retention. Your Anthropic account team can tell you whether you do. Anthropic calls these models Covered Models.